**I just installed Claude Code in my terminal and inherited a repo I've never seen. Do I have to paste files in before it can explain anything?**

No pasting is needed. Claude Code reads your project files as needed, so you don't have to add context by hand. Start `claude` from the project directory and ask in plain language:

```text
what does this project do?
```

Claude analyzes the files and gives you a summary. From there, narrower questions work the same way:

```text
what technologies does this project use?
```

```text
where is the main entry point?
```

```text
explain the folder structure
```